**Q: Our team set up most of its Claude projects before RAG for projects existed. Do we need to recreate them to get the bigger capacity?**

There's no need to recreate them. All existing Claude projects automatically benefit from retrieval augmented generation (RAG) when their project knowledge exceeds context limits, that is, when the uploaded content outgrows what fits in the context window.

At that point Claude starts using a project knowledge search tool to retrieve relevant information from your documents instead of loading everything at once, and capacity expands by up to 10x. No setup or configuration is required, and a visual indicator shows that the project is RAG-enabled. The condition is a paid plan: Pro, Max, Ultra, Team, or Enterprise.